**Review notes: a tool-using assistant built on the Messages API**

These comments review a proposed internal assistant that gives Claude two custom tools, one that looks up a project and one that looks up an invoice.

1. *The foundation is sound.* The basic round trip of tool use is in place: Claude calls a tool the team defined, the team's code runs it, and the result returns to Claude. The Claude Academy course "Tool use with the Messages API" starts from this point without teaching it, and the remaining comments draw on techniques from that course.

2. *Rewrite the tool descriptions.* Both descriptions say only that the tool looks up a record. A tool description should tell Claude when to use the tool, so each one needs to state whether it serves project questions or invoice questions.

3. *Turn on strict tool use.* Each tool has a JSON schema for its input, but strict tool use is off. Enabling it makes Claude's tool input match that schema.

4. *Run same-response calls together.* When one response from Claude contains a call to each tool, the current design runs the first call and then the second. Parallel tool use lets the application run the tool calls in one response at the same time.

5. *Limit the planned search feature.* The proposal adds the web search tool, which Anthropic provides, so that the assistant can consult a few supplier websites. That tool can be limited to sites the developer chooses, so list those suppliers' sites.